# Questions and answers: keeping generated and vendored code away from Claude Code

**Do I need to configure anything for `node_modules/`?**

Not to keep it out of searches, provided `.gitignore` lists it. By default, content searches in Claude Code respect `.gitignore`, which keeps listed paths such as `node_modules/`, `dist/`, and `build/` out of the results.

**What about code that is committed, like a vendored SDK or generated files?**

Block those with `Read` deny rules, which are entries in the `permissions.deny` setting that prevent Claude from opening matching files. This `.claude/settings.json` handles build artifacts and vendored code:

```json
{
  "permissions": {
    "deny": [
      "Read(./**/dist/**/*)",
      "Read(./**/build/**/*)",
      "Read(./**/*.generated.*)",
      "Read(./**/vendor/**/*)"
    ]
  }
}
```

**Why do three of those patterns finish with `/**/*`?**

That ending matches everything inside a directory without matching the directory. Claude can therefore still list it or move into it, as with `ls dist` or `cd build`. This is the reason to prefer it over `/**`.

**Can I add rules that affect only me?**

Yes. Write them in `.claude/settings.local.json` at the repository root. Every CLI session inside the repository loads that file, wherever the session begins, apart from the cases in which Claude Code doesn't use the repository root, such as on Windows. Relative patterns in it still anchor at the current working directory, so use `//`-absolute paths if you start from subdirectories.

**How does an organization make the rules mandatory?**

It places them in managed settings. There they are enforced for everyone in every session, and user or project settings cannot override them.